**Resist cleaning up replies before resending them**

Tidying Claude's previous reply before the next call, for example by stripping its reasoning or reformatting it, is a habit to drop when moving to current Claude models such as Claude 4.6 and later. The conversation should grow only at its end, with each response added in the exact form the Claude API delivered, including the thinking blocks that hold Claude's reasoning. This pattern is called keeping history append-only. It matters on models with preserved thinking, where a change to an earlier message makes later thinking blocks invalid and the request can fail with a 400 error.